# A crash after changing meeting settings

Amara maintains an event-booking app, and her Android build fails right after it applies settings for an embedded Zoom meeting. The settings object she passes covers what she cares about but says nothing about language.

The Zoom partner-built plugin in the anthropics/knowledge-work-plugins repository lists a matching weakness in its React Native Meeting SDK notes. The Android bridge, which is the wrapper's Android-side code, is described there as fragile. According to the notes, `updateMeetingSetting` reads the language with this call:

```
config.getString("language")
```

It does so without robust null checks before splitting the value. The notes warn that passing a missing or invalid language can crash or throw.

Amara's first check is what her app hands to `updateMeetingSetting` on Android. Since both absent and invalid values are named as triggers, she should confirm that `language` is present and valid before each call.